**Q: I set up a local MCP server in claude_desktop_config.json and it works great in Claude Desktop. I assumed that made it a custom connector on my account, so why isn't it showing up on claude.ai?**

A local MCP (Model Context Protocol) server configured in Claude Desktop through `claude_desktop_config.json` is a separate mechanism from a custom connector. The local server uses your local network. A custom connector is brokered through your Claude account and connects to a remote server from Anthropic's servers.

Local servers aren't available in claude.ai, which explains what you're seeing. With Cowork, it depends on where the session runs: a Cowork session in the cloud can't use local MCP servers, while a Cowork session running locally on your device can.